**Scanned contract in, plain text out, from a terminal**

*What's the full `ant` command for getting the text from a scanned PDF, with no JSON wrapper in the output?*

Send the PDF as a base64 document block next to an instruction, here to `claude-opus-5-6`:

```sh
ant messages create --model claude-opus-5-6 --max-tokens 1024 \
  --message '{role: user, content: [
    {type: document, source: {type: base64, media_type: application/pdf, data: "@./scan.pdf"}},
    {type: text, text: "Extract the text from this scanned document."}
  ]}' \
  --transform 'content.#(type=="text").text' -r
```

The `ant` CLI reads `scan.pdf` and base64-encodes it because it is binary. `--transform` takes a GJSON path, and this one selects the text block by type, because the first block of the `claude-opus-5-6` response can be thinking. The `-r` flag prints the string unquoted.